Under each `anthropic.environment.work` span sits the activity for a single work item in a Managed Agents self-hosted sandbox. The environment worker in the Python, TypeScript, and Go Anthropic SDKs emits this OpenTelemetry span once per work item and groups under it a span for each tool that it runs and a span for each request that it sends. When a request delivers a tool result, the Claude API's span for that request is nested under the request's SDK span.